# Reply to a colleague planning a prototype on a Mac

Hi Dana,

You asked whether you can prototype an agent on your laptop using a self-hosted worker, the process that serves a `self_hosted` environment in Claude Managed Agents. You can, since macOS hosts are supported.

Your model choice of `claude-sonnet-5-6` is fine. Managed Agents supports Claude Sonnet 4.6, 5, 5.5 and 5.6, and Claude Opus 4.6, 4.7, 4.8, 5, 5.5 and 5.6 plus `claude-opus-4-5-20251101`. It also supports Claude Fable and Claude Mythos at 5, 5.1 and 5.2, `claude-mythos-preview`, Claude Haiku 5.5 and `claude-haiku-4-5-20251001`.

Expect beta status. On both the Claude API and Claude Platform on AWS, the feature sits under the header `managed-agents-2026-04-01`. Your test sessions are stateful, and their transcripts stay until you delete them. ZDR (zero data retention) eligibility doesn't apply, except for self-hosted Managed Agents under Legacy ZDR.

On the laptop itself, skip `/workspace`. The macOS root volume is read-only, so `mkdir` can't create it. Use your home directory, and create the folder before launching, because the `ant` CLI worker needs its `--workdir` to exist at startup:

```bash
mkdir -p ~/workspace
ant beta:worker poll --workdir ~/workspace
```

This assumes `ANTHROPIC_ENVIRONMENT_ID` and `ANTHROPIC_ENVIRONMENT_KEY` are set. Skills get downloaded into that folder, and tools read and write files there. Shell commands will run under the system Bash 3.2, which is what the worker's `bash` tool uses on macOS.

You mentioned memory stores as a second step. They place further requirements on the host, and a Mac has to be prepared before the worker can use them.

Regards,
Lee